**Q: Can the Salesforce Development plugin build Flows for me, or is it only for Apex code?**

It builds Flows as well. The Salesforce Development plugin in the Claude marketplace includes a skill named `automation-flow-generate`, which generates Salesforce Flows using the MCP tool `execute_metadata_action`. The skill's description says to use it when the user asks to create, build or generate a flow. The flow types it names include Screen, Autolaunched and Record-Triggered flows, with both before-save and after-save variants of the Record-Triggered type. Apex authoring is handled by a separate skill in the plugin, `platform-apex-generate`.